**A description whose opening says nothing**

Ibrahim is reviewing the actions that his map-annotation MCP App offers Claude. One description starts with the line "Overview:" and explains its purpose three lines later. He asks whether the layout matters.

It does for app tools, which a view (one rendered instance of the app's UI) registers for Claude to call. When Claude lists a view's tools, it receives each tool's name and only the first line of its description, up to 200 characters. The remainder arrives when Claude looks up that tool. In the listing, Ibrahim's tool would be described as "Overview:" and nothing more.

He rewrites the first line so that it stands alone within 200 characters: "Drop a labeled pin on the map that is open in this view." Details about coordinates go on later lines. App tools aren't available in every organization or conversation.